**Worked example: tuning adaptive thinking in a cached debugging conversation**

A developer builds a debugging assistant on the Claude API with adaptive thinking, where Claude decides on each request how much to reason. Conversations are long and the prompt is cached.

**Step 1: start from the default.** The first version changes nothing, so thinking follows the request and the model's default effort. Testing then turns up fast, shallow answers to bug reports that needed care, which is a sound reason to adjust.

**Step 2: set effort.** Effort comes before wording because it is the main control. The developer selects `high`, which thinks on most requests that gain from it and goes deep on complex ones. Above it are `xhigh`, which thinks more readily and deeply for long exploration, and `max`, whose length is limited by `max_tokens` alone.

**Step 3: add a system prompt line.** Tests at `high` still show too little thinking, so this text goes into the system prompt, where it covers every turn:

```text
This task involves multistep reasoning. Think carefully before responding.
```

Had the problem been excess thinking, the line would have been: "Thinking adds latency and should only be used when it will meaningfully improve answer quality, typically for problems that require multistep reasoning. When in doubt, respond directly."

**Step 4: handle an easy turn.** One message asks a simple factual question. Ending it with `Answer directly without deliberating.` steers that turn only and leaves the cached prompt as it was.

**Step 5: handle a shift in depth.** Partway through, the conversation moves from small fixes to an open investigation. Per-message effort is the tool for a depth change of this kind in a cached conversation.